**Q: I learn best from a concrete project. If I work through the Claude Cookbook orchestrator-workers example, what do I end up with?**

You build a marketing copy generator in Python. The recipe, published on December 19, 2024, takes a product description request as its input. An orchestrator LLM first analyzes what types of marketing copy would be valuable for that request. It then dynamically generates specialized task descriptions for worker LLMs. The workers produce multiple content variations optimized for different audiences, and the system returns the coordinated results from all of them. The types of copy are not hardcoded, since the orchestrator chooses them at runtime based on the request it receives.